`onUserShareStatusChanged` is the delegate callback where a Zoom Video SDK app on Windows subscribes to a remote user's screen share. It receives an `IZoomVideoSDKShareAction`, and the Zoom plugin's "SDK Architecture Pattern" guide makes the subscription through that object:

```cpp
void onUserShareStatusChanged(IZoomVideoSDKShareHelper* helper,
                              IZoomVideoSDKUser* user,
                              IZoomVideoSDKShareAction* shareAction) override {
    shareAction->subscribeWithView(shareHwnd, ZoomVideoSDKVideoAspect_Original);
}
```